A persisted line such as `export PATH="$PATH:./node_modules/.bin"` works for Bash commands in Claude Code because Bash evaluates it, `$PATH` included. Ahead of every Bash command, the stored lines are executed as shell code, and only then does the command run. Those lines live in the file that `CLAUDE_ENV_FILE` points to, which SessionStart, Setup, CwdChanged, and FileChanged hooks can write. The same flexibility doesn't extend to PowerShell commands, which get no variables from the file when it contains a line like that.